**Which demo puts a storefront agent and a merchant agent on one ticketing engine?**

To see a storefront agent and a merchant portal agent working against the same ticket inventory, look at the entertainment vertical of the GitHub repository anthropics/commerce-agents. A single ticketing engine sits beneath both agents, so neither side keeps a separate engine of its own. The demo's name is ACME Tickets, and its files are in `examples/entertainment/`.